Darwinbox is listed as a plugin in the Claude marketplace, where it links Claude to the Darwinbox HR platform. Its listing says that users can apply for leave, track attendance, manage hiring and onboarding, file expenses and more in Darwinbox while working from Claude. All of this happens under the permissions that the user already holds in Darwinbox.